# Study notes: patterns in the SDK resource names for Claude Managed Agents on Amazon Bedrock

The Claude Managed Agents beta on Amazon Bedrock exposes three resources through the SDK: agents, sessions and memory stores. Their names follow a few patterns that make them easier to remember.

**Go and Java insert a Bedrock segment.**

- Go: `client.Beta.Bedrock.Agents`, `client.Beta.Bedrock.Sessions`, `client.Beta.Bedrock.MemoryStores`
- Java: `client.beta().bedrock().agents()`, `client.beta().bedrock().sessions()`, `client.beta().bedrock().memoryStores()`

**C# capitalizes like Go but has no such segment.** Its paths are `client.Beta.Agents`, `client.Beta.Sessions` and `client.Beta.MemoryStores`.

**PHP uses arrows.** Write `$client->beta->agents`, `$client->beta->sessions` and `$client->beta->memoryStores`.

**Python and TypeScript part ways on the two-word resource.** The plain names are `client.beta.agents` and `client.beta.sessions`. For memory stores, Python writes `client.beta.memory_stores` with an underscore and TypeScript writes `client.beta.memoryStores` in camel case.

These names win in any conflict. The other Claude Managed Agents guides cover the Claude API, whereas the Bedrock beta is operated and billed by AWS, and where those guides show a different path the Bedrock name is the one to type.

The request fields have a reference of their own. All three resources come with dedicated parameter types, and reading a type reveals what its request contains. `BedrockAgentCreateParams`, used when creating an agent, is one of them.

**Self-test.** Which path reaches sessions in Go? It is `client.Beta.Bedrock.Sessions`. A developer who drops the middle segment ends up with `client.Beta.Sessions`, which is the C# name.